Searching the cluster for a config file to open, a developer on a parking-garage permit agent finds nothing obvious to edit. The value to be entered is text made of digits with a leading zero, `0123`.

On Kubernetes, a self-hosted Claude Managed Agents server takes its YAML settings file from the server Helm chart. The file is the chart's `server.config` value, and the place to edit it is your values file, so that is what the developer opens.

The digits need care. Text that resembles a number or a boolean has to be quoted in the settings, so the developer types `"0123"` with the quotation marks. Without them, one of two things might happen: the server might not start, or Helm might alter the value and report no error, which would leave the permit agent's server running with something other than what was typed.